**I assumed ClickHouse Cloud was just a tool for data engineers. Is that right?**

That is only part of the picture. The Claude Marketplace listing for ClickHouse Cloud, a fully managed analytical database, names three groups that use it: data engineers, developers and AI agents. Data engineers are on the list, but so are developers, and so are software agents that run queries themselves. According to the listing, all three use ClickHouse Cloud to query millions of rows per second. Agents have their own routes to the data: ClickHouse Agents, powered by Claude, is built into the service, and other AI agents can query through ClickHouse's MCP server.